# How to Open and Work a PagerDuty Incident Through the API

These steps follow the endpoint reference of the `pagerduty-api` skill in Anthropic's `claude-tag-plugins` repository. Bodies are shown in its shorthand, where a key without a value is one that you fill in.

**1. Create the incident.** Send `POST /incidents` with a `From:` header, which this call requires. Related objects are named by reference, meaning an `id` plus a `type`.

```
{"incident":{"type":"incident","title","urgency":"high",
 "service":{"id","type":"service_reference"},
 "priority":{"id","type":"priority_reference"},
 "escalation_policy":{"id","type":"escalation_policy_reference"},
 "assignments":[{"assignee":{"id","type":"user_reference"}}],
 "body":{"type":"incident_body","details"},"incident_key"}}
```

**2. Use the right identifier.** To read the incident back, call `GET /incidents/{id}` with its alphanumeric `Q...` ID, not with `incident_number`.

**3. Acknowledge it.** `PUT /incidents/{id}` also requires `From:`. The object's type is now `incident_reference`, and `status` can be `acknowledged` or `resolved`. The same call can change `urgency`, `escalation_level`, `assignments`, `priority`, `title` and `resolution`.

```
{"incident":{"type":"incident_reference","status":"acknowledged"}}
```

**4. Record a note or snooze.** Post `{"note":{"content":"..."}}` to `/incidents/{id}/notes`, or post `{"duration":<seconds>}` to `/incidents/{id}/snooze`. Each of these needs `From:`. A GET on the notes path reads the notes back.

**5. Fold other incidents in.** `PUT /incidents/{id}/merge` merges the listed source incidents into the one in the path.

```
{"source_incidents":[{"id","type":"incident_reference"},...]}
```

**6. Update several at once.** Leave the ID out and call `PUT /incidents` for a bulk update.

```
{"incidents":[{"id","type":"incident_reference","status",...},...]}
```